The owner of a mid-sized agency watches staff lose whole days to spreadsheet work for each client report, and thorough yearly planning never gets done. Layer, a 25-person Norwegian agency and Supermetrics customer, had the same problem. Using the Supermetrics connector for Claude, Layer now finishes in 20 minutes client reports that used to take 10 hours of manual spreadsheet work, according to Anthropic's case study. Most of that short window, 17 minutes, goes to dropping the finished data into the client's Google Sheet. Annual media plans changed too. They were once too time-consuming to build thoroughly, and they became standard practice at Layer because Claude pulls historical cross-channel results straight into the agency's templates.